Using a quick one-line command, a developer at a bicycle-parts distributor produced a self-signed certificate and plans to use it as the signing authority for the link between Claude Platform and the company's MCP server. He hasn't checked which extensions it carries.

When you issue your own certificates for MCP tunnels on Claude Platform (research preview), the CA certificate needs three things in its extensions:

- `BasicConstraints` present with `CA:TRUE`, marked critical.
- `KeyUsage` that includes `keyCertSign`.
- `SubjectKeyIdentifier` present.

The last one ties the pair together. The server certificate presented by the tunnel proxy must have an `AuthorityKeyIdentifier` extension that matches the CA's `SubjectKeyIdentifier`. He inspects his certificate, reissues it if anything is absent or `BasicConstraints` isn't critical, and then uploads it with `POST /v1/tunnels/{tunnel_id}/certificates`. Alternatively, the tunnel's setup component generates compliant certificates automatically.